**Ontra in the Claude Marketplace: An Overview**

Ontra appears in the Claude marketplace as a plugin, listed under the tagline "Query your Ontra data directly from any AI tool." The component behind that listing is the Ontra MCP Server, a connection that lets Claude and other AI tools reach the data a user keeps in Ontra. Its stated purpose is to remove the need to switch between applications: a person working in Claude can put a question about Ontra data to Claude directly instead of opening Ontra separately.

The range of subjects that users can ask about is broad. The listing names legal entities, ownership structures, funds, people, agreements, tax classifications and jurisdictions, and it adds "and more," so these seven topics are examples rather than a complete set.

Access control carries over from Ontra itself. According to Ontra's marketplace listing, results returned through the Ontra MCP Server respect a user's existing Ontra permissions. The practical effect, as Ontra describes it, is that users only see data they already have access to. Connecting through Claude does not, by that account, widen what any individual can view; two colleagues with different Ontra permissions asking the same question would each receive results limited to their own access.